The sole programmer at a small tutoring company has an afternoon to move her Zoom app to a newer library release, and she wants to know what to do first. The Zoom plugin, a partner-built Claude plugin in anthropics/knowledge-work-plugins, gives a safe upgrade checklist for Rivet, the `@zoom/rivet` package, in its rivet-sdk skill. The checklist opens with three steps.

First, pin both the current and the target `@zoom/rivet` versions. Second, compare the TypeDoc module pages, found under `zoom.github.io/rivet-javascript`, for changed constructor options and endpoints. Third, validate the event names and payload fields that her app's handlers use.

These steps match risks that the same skill lists: endpoint wrapper signatures can change, and event payload shapes can differ for webhook types. Two further items follow on the checklist, covering the OAuth flow with token persistence and the per-module port and `/zoom/events` mapping.